**Telling the tool runner what a summary should keep (Anthropic TypeScript SDK)**

To say what should be retained when a tool-runner conversation is condensed, give custom `instructions` with `type: 'summarize'`. This is the config that `messages.create()` takes in its `compaction` param under the `compact-2026-09-04` beta, and a runner from `anthropic.beta.messages.toolRunner()` takes it as the argument of `compactBeforeNextTurn()`. Repeated calls do not queue up: until the compaction runs, the latest call overrides the earlier one, so only the second config below applies.

```ts
runner.compactBeforeNextTurn();
runner.compactBeforeNextTurn({ type: 'summarize', instructions: 'Keep the page URLs found so far.' });
```